# Annotated trace: spotting a Skill at work in an agent log

Agent Skills are directories of instructions and resources, each built around a `SKILL.md` file, that Claude reads when a task calls for them. These notes label the evidence that a Skill leaves in a conversation log, for a model that supports Skills such as `claude-sonnet-5-5`.

**Line 1: the system prompt.** After the agent's core system prompt comes a short snippet for each installed Skill. Until a Skill is triggered, that snippet (its name and description) is all the context window holds of it.

**Line 2: the user message.**

```text
Fill out this PDF based on what you know about me
Attached: /mnt/uploads/order_form.pdf
```

**Line 3: the trigger.** Claude triggers the PDF Skill by reading it with a Bash call:

```bash
cat /mnt/skills/pdf/SKILL.md
```

**Line 4: a tool result.** The instructions appear as the `stdout` of that call's result. Skill files enter the context as tool results in the conversation.

**Line 5: a second Bash call.** `SKILL.md` refers to a forms guide, and this request concerns a form, so Claude fetches the file separately and receives another tool result:

```bash
cat /mnt/skills/pdf/forms.md
```

**When line 5 is missing.** A shorter trace can still be correct. Take a custom Skill named `pdf-processing`, which is distinct from the pre-built `pdf` Skill. Given "Extract the text from this PDF and summarize it," Claude runs `cat pdf-processing/SKILL.md`, determines that form filling isn't needed, and leaves `FORMS.md` unread.

Both logs follow one sequence: metadata present from startup, a user request, a `cat` of `SKILL.md`, a decision about referenced files, and completion of the task.